**When a tool call gets no `tool_result` after a fallback hop**

Sometimes a `tool_use` block from a response should go unanswered in the next beta Messages API request. This happens when the block was removed from the assistant turn before resending it, because no `tool_result` is sent for an omitted call. The removal itself is required: certain blocks positioned earlier than the turn's last `fallback` block, the marker separating pre-hop from post-hop content, have to be excluded when the turn goes back to `POST /v1/messages`. To learn which ones stay, consult the refusals and fallback guide.